A data analyst at a community lender has years of past loan records and wonders whether a model trained on those alone is something peers have tried. Pacific Community Ventures (PCV), a Bay Area community development financial institution (CDFI), has done so. Chief Data Officer Sachi Shenoy told Anthropic in June 2026 that PCV's financial model uses a machine learning classifier trained only on data points from PCV's lending history. She added that PCV was also helping a cohort of other CDFIs build customized financial models. Each of those models is trained only on that CDFI's own historical data, so every lender in the cohort gets a model that draws on its own record and not on PCV's.